Dana runs open source compliance and patent filings for a hardware startup. She has no trademark work and has never asserted a right against anyone, so questions about how hard to pursue infringers would leave her with nothing to say. The ip-legal plugin's cold-start-interview skill, in Anthropic's claude-for-legal repository, tells Claude to skip Part 4 (enforcement posture) entirely when the user's selected IP areas include no enforcement work. Its example matches Dana: OSS compliance plus patent prosecution, with no trademark and no assertion.

Mixed practices are handled more finely. Suppose Dana also enforced trademarks while her patent prosecution and open source work involved no enforcement. The skill then has Claude ask the enforcement questions only for the area that has it, which in her case would be trademark.